**Which Compliance API activity shows an account linked in the Verification Portal?**

Linking an account to an organization in the Verification Portal produces an activity in the feed that Anthropic's Compliance API serves from `GET /v1/compliance/activities`. To learn which account was involved, read `account_id`, a string that can be an AWS account ID, the number of a Google Cloud project, or the ID of a user profile. The response object is called `VerificationPortalAccountLinked`, and its `type` value is `verification_portal_account_linked`.